Monitoring errors, traces, incidents and traffic on a deployed app is the job of eight tools named in one Claude marketplace listing: `list_errors`, `get_error`, `list_traces`, `get_trace`, `list_incidents`, `get_traffic`, `get_analytics` and `get_browser_vitals`. They are part of Nimbus Land, the plugin for deploying and running apps on hosting in Canada.